**Can I decode the `iss_abc...` part of a Claude Managed Agents issuer URL to pull out the company name or an account number?**

That ID is opaque, so don't try to read meaning from it. In a workload authorization grant (the JWT Anthropic sends your token endpoint, in beta and available by request), two Anthropic-set claims identify the customer organization that runs the agents. `iss` holds the customer's issuer URL, and `tenant` holds the ID at the end of that URL:

```json
{
  "iss": "https://identity.anthropic.com/issuers/iss_abcdefghijklmnopqrstuv",
  "tenant": "iss_abcdefghijklmnopqrstuv"
}
```

To learn which customer a grant belongs to, match `iss` exactly against the full issuer URLs that you stored with your customers' accounts.